**Can I launch Claude Code straight into the no-flicker mode from my shell? And if I do, am I locked into it?**

Yes to the first, no to the second. Set the `CLAUDE_CODE_NO_FLICKER` environment variable to `1` before Claude Code starts:

```bash
CLAUDE_CODE_NO_FLICKER=1 claude
```

This starts you in fullscreen rendering, the research preview renderer, unless screen reader mode is on or you also set `CLAUDE_CODE_DISABLE_ALTERNATE_SCREEN=1`, which is checked first and selects classic. Having the variable set in your shell doesn't trap you: `/tui default` still switches you to the classic renderer from within the conversation.